Two colleagues disagree about how much detail a design prompt for Claude needs. One lists an exact color value for every element; the other writes a single loose line and assumes Claude knows the company's taste. Anthropic's article "Improving frontend design through Skills," published November 12, 2025, advises against both. Echoing Anthropic's context engineering article, it recommends prompting at the right altitude, meaning the right level of specificity. Too low is hardcoded logic, such as specifying exact hex codes. Too high is vague guidance that assumes shared context. Detailed technical instructions aren't required, Anthropic says: targeted language that gets the model thinking more critically about design axes like typography or backgrounds is enough to draw out stronger output. An instruction such as "use atmospheric backgrounds instead of solid colors" names an axis and a direction without fixing every value.